**Q: I need citations I can check in the regulatory brief. Which connector?**

CoCounsel Legal (Thomson Reuters). Adding this connector in Claude Cowork lets Claude ground an applicability brief in authoritative content, with citations you can verify. An applicability brief is the document that says what changed in a regulation, which provisions apply to your company, and what to do by when.

CoCounsel Legal is added like the other connectors, such as Google Drive and Microsoft 365: one connector for each tool you want Claude to use, with permissions and access under your control. Your own product descriptions and policies still supply the company context, from the working folder you give Claude.